Before each sprint, a product manager named Sofie makes a fresh Zoom board for the retrospective and clears out old ones. Her teammate is scripting the routine and expects all five actions to follow one permission pattern.

They do not. The granular OAuth scopes reference in the Zoom plugin for Claude, in Anthropic's knowledge-work-plugins repository, lists these scopes (OAuth permission strings) for the Zoom Whiteboard Document endpoints:

| Endpoint | Unsuffixed scope | `:admin` scope |
|---|---|---|
| Get a whiteboard | `whiteboard:read:whiteboard` | `whiteboard:read:whiteboard:admin` |
| Delete a whiteboard | `whiteboard:delete:whiteboard` | `whiteboard:delete:whiteboard:admin` |
| List all whiteboards | `whiteboard:read:list_whiteboards` | `whiteboard:read:list_whiteboards:admin` |
| Create a new whiteboard | `whiteboard:write:whiteboard` | not listed |
| Update whiteboard basic information | not listed | `whiteboard:update:whiteboard:admin` |

Getting, deleting and listing come in both forms. Creating is listed only without a suffix, and updating basic information only with `:admin`.